When the same request design has to run on Claude Opus 4.5 and Claude Haiku 4.5, one control won't carry over. Both models take a `budget_tokens` budget through extended thinking (deprecated on Claude Platform), but only Opus 4.5 accepts a second control that works together with that budget. The control is effort. Haiku 4.5 lacks it, while Claude Opus 4.6, Claude Sonnet 4.6, and Claude Mythos Preview have it.